**Q: Is setup a chain of calls (create session, attach vault, attach repo), or can Go do it in one shot? The agent uses GitHub's MCP server and needs the code mounted.**

One `client.Beta.Sessions.New` call covers it in Claude Managed Agents (beta). Two credentials are involved, and they live in different places. The vault, a store of credentials for MCP servers, holds the GitHub MCP credential and is attached through `VaultIDs`. The repository resource carries its own `AuthorizationToken`.

```go
session, err := client.Beta.Sessions.New(ctx, anthropic.BetaSessionNewParams{
    Agent:         anthropic.BetaSessionNewParamsAgentUnion{OfString: anthropic.String(agent.ID)},
    EnvironmentID: environment.ID,
    VaultIDs:      []string{vault.ID},
    AsyncTools: anthropic.BetaManagedAgentsSessionAsyncToolsParamsUnion{
        OfEnabled: &anthropic.BetaManagedAgentsSessionAsyncToolsEnabledParams{},
    },
    Resources: []anthropic.BetaSessionNewParamsResourceUnion{{
        OfGitHubRepository: &anthropic.BetaManagedAgentsGitHubRepositoryResourceParams{
            URL:                "https://github.com/org/repo",
            MountPath:          anthropic.String("/workspace/repo"),
            AuthorizationToken: "ghp_your_github_token",
        },
    }},
})
if err != nil {
    panic(err)
}
```

The agent, environment and vault are created beforehand and referenced here by their stored IDs.